For Claude to have a clear operating boundary when writing for a brand, Tribe AI's Brand Voice plugin builds a "We Are / We Are Not" framework. Alongside it come voice pillars, tone parameters and terminology standards based on the language the company really uses, not aspirational copy. These LLM-ready guidelines are synthesized from brand materials, and the user may say which ones, for example `/brand-voice:generate-guidelines from the discovery report and these 3 PDFs`. The Claude Cowork slash command responsible is `/brand-voice:generate-guidelines`.